A developer runs a comparison website that summarizes AI API features for visitors. The entry for Claude's ability to choose its own reasoning depth has an empty "HIPAA" cell and an empty "endpoint" cell, and she wants both filled in accurately.

Claude Platform calls this feature adaptive thinking: Claude determines per request whether to think and for how long, with no token budget set by the caller. Its HIPAA status is eligible, meaning that the feature is eligible for HIPAA readiness. The endpoint to which this data-handling eligibility applies is `/v1/messages`, and no other endpoint is listed.

She enters "Eligible" and `/v1/messages`. The neighboring zero data retention cell needs a longer value, since adaptive thinking is eligible there too but restrictions apply to Covered Models.